Between a seminar and a shift at the library, a student has about three minutes to record the call he just had with a client. He worries that doing it properly means filling out a long form.

The `/client-comms-log` skill in Claude for Law School Clinics, Anthropic's legal-clinic plugin, is designed to be light. The student's job is to write a two-sentence entry after every client contact; the skill formats that entry and appends it to the case's log. The log is append-only, so there is nothing earlier to revise.

The skill is also case-scoped, meaning it works on one case's record. Its append target is that case's `log.md` file, and it does not heavily read the plugin's configuration file at `~/.claude/plugins/config/claude-for-legal/legal-clinic/CLAUDE.md`.